`created_at` in a Claude Managed Agents webhook payload gives the moment the event occurred, for example `"created_at": "2026-03-18T14:05:22Z"`. It differs in meaning from the `webhook-timestamp` header, which times the delivery attempt. Anthropic re-stamps that header on every attempt, so a retry does not fail the freshness check in the SDK's `client.beta.webhooks.unwrap()`, which rejects payloads more than about five minutes old. Use the payload field for event time and leave the header to verification.